Resumable Messages availability covers the Claude API and these cloud platforms, all in beta: Claude Platform on AWS, Amazon Bedrock (not in AWS GovCloud), Microsoft Foundry, and Claude Models on Google Cloud in Anthropic managed and Google managed forms. The beta header is `resumption-2026-10-08`, and requests through a cloud platform send it too. The customer's agreement with Anthropic, such as the Commercial Terms of Service, governs the feature together with the Beta Services section of the Service Specific Terms.